# Questions and answers: is this a job for a Claude Cowork skill?

**What is a skill?**
In Claude Cowork, it is a folder of files and resources that acts as a reusable playbook. It teaches Claude how you want a specific kind of work done. Start a task that matches the skill, and Claude loads the playbook and follows it.

**I explain the same process to Claude over and over. Is that skill material?**
Yes. A recurring process that you are tired of re-explaining is the kind of thing a skill captures.

**How do I find my first candidate?**
Think of one process you repeat. It might be a report you run, a format you always use, or a checklist you follow. Jot it down. You do not have to build it right away and can come back to build it with Claude when you have time.

**Does a skill help only the person who built it?**
No. Skills package specific workflows so that anyone on the team can run them and reach the same quality of result.

**How does a plugin differ from a skill?**
The difference is scope. A skill covers one specific workflow, while a plugin is a single installable package, built around a job, that bundles several skills and connectors.

**Which one describes what I need?**
If you want one report, format or checklist handled your way, you are describing a skill. If you want several skills and connectors installed together for a job, you are describing a plugin.